**Q: I'm new to the Claude Security plugin and just opened my first results file. What order are the findings in? Does it matter where I start?**

Start at the top. The report spec for the Claude Security plugin for Claude Code orders the findings in `CLAUDE-SECURITY-RESULTS.md` by severity first and by confidence second. Severity (CRITICAL, HIGH, MEDIUM, LOW) reflects exploitability and impact, while confidence (`low`, `medium`, `high`) reflects how certain the finding is. Confidence only decides the order among findings that share a severity. The spec's reason is practical: "The reader stops partway down; put what matters at the top." It pictures that reader as a busy engineer who owns the code and decides in about ninety seconds whether to act on each finding.